**Who gets to shrink a task, me or the model? I'd hate for Claude Fable 5.1 to hand back a reduced version because it had doubts or hit a wall.**

You do, under the "Delivering work" system prompt block recommended for Claude Fable 5.1. It handles the two situations separately. When one part is blocked, the model completes every other part in full and states exactly what it left out and why, since scaling down is the user's call. When the model sees a real problem with the task as specified, it raises that in a sentence or two and keeps building under stated assumptions. If you hear the concern and reaffirm the request, the block treats that as your decision, and the model is to deliver everything you asked for.